A user who wants to get started on Temporal Cloud can have the setup carried out from beginning to end, including a sample Workflow run on the newly configured Temporal Cloud. In the Temporal plugin for Claude, listed at claude.com/marketplace/plugins/temporal, the skill that does this work on the user's behalf is called `temporal-cloud-setup`.